Claude Code and the Claude Agent SDK play successive roles in the Outtake team's best practice for matching a harness (an agent's environment of memory, tools, skills and guardrails) to its workload. The advice is to validate assumptions fast in Claude Code, then graduate to the Agent SDK when lower-level control over memory, context and sessions is needed. Outtake adds that builders should not rebuild the agent loop themselves. The team followed this path when taking its Recon Agent cyber investigator from prototype to production.